The enterprise-searcher agent in the Glean plugin for Claude searches enterprise knowledge across documents, Slack, email and other sources to find relevant information on a topic. Another agent in the plugin, doc-reader, reads and analyzes enterprise documents. What doc-reader extracts from them is key information, requirements or structured summaries.